Three URLs on `https://auth.<tunnel-domain>` and one on your own allowlisted host make up the endpoints that an authorization server advertises when OAuth is routed through a Claude Platform MCP tunnel (research preview).

```json
{"issuer": "https://auth.<tunnel-domain>", "authorization_endpoint": "https://<your-allowlisted-host>/authorize", "token_endpoint": "https://auth.<tunnel-domain>/token", "registration_endpoint": "https://auth.<tunnel-domain>/register", "code_challenge_methods_supported": ["S256"]}
```

With these values, browsers use the public host for authorization while Anthropic's back end uses the tunnel for tokens and registration. This split-endpoint document is the response to `/.well-known/oauth-authorization-server`.